`user_input` is one of three optional attributes of `web_fetch.url_sources` in the `anthropic_beta_agent` resource, which the Anthropic Terraform provider uses to define a Claude Managed Agents agent. It sets whether the web_fetch tool may fetch URLs that appear in the text of user messages. Only two values are accepted: "all", the default, and "none". Unlike its siblings `client_tool_results` and `server_tool_results`, it has no `only` or `except` list. Its full path is:

```
tools.agent_toolset_20260401.configs.web_fetch.url_sources.user_input
```